# Deciding whether Claude Models on Google Cloud (Anthropic managed) fits your Claude Code team

Claude Models on Google Cloud (Anthropic managed) is the Claude API, run by Anthropic and reached through your Google Cloud project. Work through three questions before moving Claude Code users onto it.

**Does anyone depend on a feature that this provider lacks?** The features you can't use include:

- Fast mode in the Code tab of Claude Desktop
- Remote Control and cloud sessions
- MCP connectors from claude.ai
- Channels
- The `/design-sync` and `/import` commands
- Server-managed settings

That list is partial. The feature availability summary in the Claude Code documentation has a **Google Cloud (Anthropic managed)** tab that shows further features that are unavailable or only partially supported.

**Do you need to enforce settings across the team?** You still can, but not with server-managed settings. An administrator uses managed settings on each developer's machine instead.

**Does the team work in auto mode?** In auto mode, Claude Code by default asks Claude Models on Google Cloud (Anthropic managed) to check Claude's actions before they run. How you confirm that the checks are running for the main conversation depends on how Claude Code connects:

| Connection | Test |
| - | - |
| Direct | On Claude Code v2.1.319 or later, send a prompt in auto mode, wait for the reply, run `/status`, and look for `Enabled` in the **Auto mode server** row |
| Through a gateway or proxy | Follow the "Debug auto mode checks" instructions in the Claude Code documentation |